**IP allowlisting and API errors**

Once an organization turns on IP allowlisting, the beta feature that limits access to trusted IP ranges, API requests to covered endpoints fail if they come from an address outside the list. The Claude Messages API shows what the rejection looks like: it answers with HTTP status 403, the error type `permission_error`, and this message:

```text
Your IP address isn't in this organization's allowed range.
```